# How to set up Claude Cowork for writing a PRD

These steps prepare Claude Cowork to draft a PRD (product requirements document) from a problem statement.

**1. Add the Product Management plugin, if it is available.** The plugin supplies skills for writing specs, synthesizing research, running competitive analysis and keeping the roadmap honest. The skill that matters most for this job is `/write-spec`, which is already structured to interview you about the problem and produce a sectioned PRD. Other spec-writing skills ship alongside it. If your admin manages plugins and this one is not available to you yet, skip the step. A plain prompt that asks Cowork to interview you and then draft the PRD works without the plugin.

**2. Connect your tools.** Open Customize → Connectors in Cowork and set up the connectors you want. Connectors let Cowork work directly with your systems, and the permissions and access stay under your control.

**3. Gather your files in one place.** Drag the files you will use into a single folder on your machine:

- your organization's PRD template, for example `prd-template.docx`
- a recent PRD written at a depth you like, for example `PRD-bulk-export.docx`
- optionally, research notes on the problem, for example `saved-views-research-notes.md`

**4. Point Cowork at the folder.** It becomes the working folder and appears in Cowork's chat bar, for instance as `Product / prds`. Cowork reads its inputs from this folder, and the new PRD is saved back to the same place.